**Q: Isn't the DCF sensitivity supposed to be a waterfall in Anthropic's initiating-coverage report template?**

No, it is a heat map. In the initiating-coverage template from Anthropic's anthropics/financial-services repository, the waterfall is a separate DCF (discounted cash flow) chart that runs from the present value of cash flows to equity value. Both belong to Valuation, on pages 31-34.

The remaining valuation charts are a trading comps scatter plot of growth vs. multiple, peer valuation multiples as a grouped bar chart, a valuation football field, and price target scenarios as bars showing upside and downside. The football field is a range chart: horizontal bars showing the low-to-high range from each valuation method. Trading comps are comparable companies used as valuation benchmarks.